MyGeotab MCP is a plugin listed in the Claude marketplace on claude.com. It brings a fleet's live data from MyGeotab into Claude, so that the fleet can be examined and acted on in a conversation. The listing carries the tagline "Bring your fleet into Claude — analyze, manage, and act" and offers an "Add to Claude" button.